**Q: I'm new to this and comparing gateway products. What kind of endpoint does one have to expose for Claude Code to talk to it?**

An LLM gateway, the service that forwards Claude Code's requests to your model provider, must accept one of the API formats that Claude Code supports. Most gateways serve the Anthropic Messages API at this path:

```
POST /v1/messages
```

The steps for rolling out a gateway across an organization assume that format, so the checkpoint requests go to an address such as `https://llm-gateway.example.com/v1/messages`. The Messages API is one supported format among several. If a product serves something else, confirm that its format is one Claude Code supports before you choose it.